**How do I temporarily stop a scheduled agent without losing it?**

*Our Claude Managed Agents cron deployment should go quiet for a week while we rework things, but we want it back afterwards. We might also need to kick it off by hand during that week.*

Pause it. The PauseDeployment operation in Claude Managed Agents (beta) suppresses the scheduled triggers of a deployment:

```
POST /v1/deployments/{deployment_id}/pause
```

Pausing fits both of your needs. It's reversible, so you can bring the schedule back later with the unpause endpoint. It also affects only scheduled triggers, which means manual runs are still allowed for as long as the deployment stays paused. The Python and TypeScript SDK method is `client.beta.deployments.pause`.